With an identity token sitting at a path such as `/var/run/secrets/anthropic.com/token` and four IDs in hand, a Python program can federate with the Claude API using explicit credentials:

```python
from anthropic import Anthropic, WorkloadIdentityCredentials, IdentityTokenFile

creds = WorkloadIdentityCredentials(
    identity_token_provider=IdentityTokenFile("/var/run/secrets/anthropic.com/token"),
    federation_rule_id="fdrl_...",
    organization_id="00000000-0000-0000-0000-000000000000",
    service_account_id="svac_...",
    workspace_id="wrkspc_...",
)
client = Anthropic(credentials=creds)

message = client.messages.create(
    model="claude-opus-5-6",
    max_tokens=1024,
    messages=[{"role": "user", "content": "Name three prime numbers."}],
)
```

The `client.messages.create(...)` call is an ordinary one. What makes this Workload Identity Federation is the object handed to the `credentials` argument of the Anthropic Python SDK client, an instance of `WorkloadIdentityCredentials`.